Inputs and outputs of a Claude chat or session may stay with Anthropic for as long as 2 years, and having HIPAA readiness or zero data retention (ZDR) on the Claude API does not remove that possibility. A legal requirement is a separate reason data may be kept under either arrangement. The trigger for the 2-year limit is a flag raised by Anthropic's automated trust and safety systems.